**Honestly, I don't get when the position of my compaction cut starts to matter for thinking. Is this something every app has to worry about?**

Not every app. Keep-tail compaction, a beta on the Claude Messages API, has you choose a cut: messages before it are summarized, and messages from it on are resent verbatim. Thinking validity in those kept turns becomes your concern when you send thinking blocks back on a model with preserved thinking. In that situation the cut is no longer a free choice, because one of the conditions for kept thinking limits its position. Cutting between a reply and the next `user` message works, as does cutting at the end of a request you already made.

A separate rule always applies: keep each tool call and its result on the same side of the cut.